**Worked example: a separate starting model for a research team**

An Owner of a Claude Enterprise organization wants most members to stay on Anthropic's recommended default model, while the research team begins each conversation on Claude Opus 4.7. A custom role default handles this, because a role's default model applies to members assigned to that role and takes precedence over the organization default, which otherwise covers everyone.

The Owner leaves the organization default alone and edits the team's custom role, named Research in this example:

1. She clicks the Research role. Creating a new role would also work.
2. On the Models tab, Default model shows "Organization default," the value every role has until a specific model is chosen.
3. She selects Opus 4.7. The selection is possible because the role has access to that model; models a role can't access can't be selected.
4. She clicks "Save role."

A week later she notices that researchers who switch models keep starting on their last choice, since Claude remembers it. A role that sets its own default model has its own "Always start with the default model and effort level" switch in the role editor. She opens the role, confirms the default model on the Models tab, turns the switch on, and clicks "Save role."

Researchers can still adjust the effort level in any conversation, within two limits: the organization's effort cap for that model and any cap the Research role sets. If the default effort sits above one of those caps, a researcher's conversations open at the highest level permitted.

Custom roles affect only members whose role is set to "Custom." Members with the User, Admin, or Owner role get the organization default.